Every chat turn in a board-game rules helper carries a round number, which the developer bolted onto the SDK's message type in TypeScript. The declaration compiled for months and fails right after the upgrade to `@anthropic-ai/sdk` v1.

In that version of the Claude SDK, which uses API version `2026-10-21`, `Anthropic.MessageParam` is no longer one interface. It is the union `UserMessageParam | AssistantMessageParam | SystemMessageParam`. An interface can't extend a union, and a class can't implement one, so both `interface … extends` and `class … implements` break.

An intersection type alias adds the field while still allowing any role:

```typescript
// Before
interface RoundMessage extends Anthropic.MessageParam {
  round: number;
}

// After
type RoundMessage = Anthropic.MessageParam & { round: number };
```

The other fix is to name one role's type. If only the players' questions carry a round number, the declaration can name `UserMessageParam` instead of the union.